# How to Equip a Claude Agent That Makes Social Media Videos

These steps follow the marketing agent example in Claude Academy's course on Claude with Google Cloud's Vertex AI.

**1. Supply a goal and tools instead of a script.** An agent differs from a workflow in that you do not define a rigid sequence of steps. You hand Claude the objective and a tool set, and Claude plans how to use the tools to achieve it.

**2. Choose the tools.** An effective set for a video creation agent might include four:

- `bash`, which provides access to FFMPEG for video processing, such as stitching images and sound into video
- `generate_image`, which creates images from text prompts
- `text_to_speech`, which converts text to audio
- `post_media`, which publishes content to social media

**3. Check the level of abstraction.** Each tool should be general enough to be useful in multiple contexts. It should also be specific enough to accomplish meaningful work when combined with the others.

**4. Expect hands-off requests.** A user might write, "Create and post a video on Python programming." The agent handles everything automatically.

**5. Expect collaborative requests too.** Another user might write, "I want you to make a video on Python, but first I want to pick out an initial image for the video." The agent can generate a sample image, show it to the user for approval, and proceed with creating the video once the user confirms.

The same four tools support both kinds of interaction, and this flexibility comes from the tools having the right level of abstraction.